**Why raw pages show up next to the answer**

A scholarship-matching agent has Claude pull deadlines from university pages using dynamic filtering, where Claude runs code to filter fetched content before it enters the context. The developer notices that API responses still contain the fetch result blocks that the code consumed, and asks whether that is a bug.

It is the default. The web fetch tool's `response_inclusion` parameter governs how fetch result blocks appear in the response when a completed code execution call in that same response consumed the result. Its default value is `"full"`, and the alternative, `"excluded"`, drops those nested blocks.

The parameter requires `web_fetch_20260318` or later, so an agent on `web_fetch_20260209` or `web_fetch_20260309` must change its tool `type` first. It is unavailable on Microsoft Foundry deployments hosted on Azure. Results of direct fetches, and of code execution calls that paused before completing, are always returned in full.